"Any Claude model can do this, I assume," says the backend lead of a used-car valuation site. He wants Claude to script dozens of auction-price lookups and return just the median.

He is describing programmatic tool calling, in which Claude's code calls your tools from a code execution container. His assumption is wrong: the feature is available on select models only, and the set depends on the platform. Four platforms offer it through the Messages API: the Claude API (19 models), Claude Platform on AWS (15), Claude Models on Google Cloud (Anthropic managed) (18), and Microsoft Foundry (hosted on Anthropic) (18).

He should check model and platform as a pair. Claude Mythos 5.2 is listed on the Claude API but not on Claude Platform on AWS, while Claude Sonnet 5.6 is listed on all four. Requests also need code execution tool version `code_execution_20260120` or later.